**Since a message thread means I send fewer bytes to Claude, my bill drops and I can delete my cache breakpoints. Correct?**

Neither follows. Message threads, a beta feature of the Claude Messages API, shrink your requests by holding the conversation on the server, but pricing stays the same and so do rate limits. What a thread improves is request size and time to first token in long conversations.

A thread also caches nothing for you. Prompt caching remains your job: you pick the cache breakpoints just as you would without a thread, although some caching limits differ inside one. Since `system` and `tools` go only in the request that creates the thread, any `cache_control` on them goes in that create request as well.